**With the Claude apps gateway, the policy is only applied once when someone signs in to Claude Code, correct?**

No, sign-in is only when the client receives the policy. The Claude apps gateway then enforces that policy on every request. An administrator defines the managed settings once on the server, and Claude Code clients pick them up when developers sign in. Allowed models and default settings can be adjusted centrally. Anthropic describes the earlier situation on Amazon Bedrock and Google Cloud as one where settings had to be pushed manually to every laptop.